**Created an external key config by mistake and never hooked it to a workspace. Is it encrypting anything? Can I remove it?**

It isn't encrypting anything, and it can be deleted. In the Claude API's beta external keys feature, the encryption path uses only a config that is attached, meaning at least one workspace uses it to encrypt its data. A config whose `attachment` field looks like this is inert:

```json
"attachment": {
  "type": "unattached"
}
```

Look at that field on the `BetaExternalKey` object before cleaning up. Archived workspaces count toward attachment just as live ones do, since their data stays encrypted under the config, while deleted workspaces don't count. A config showing `"attached"` is still in use.